**I have months of Cowork tasks and a few projects set up. Will I have to rebuild everything when Claude merges Cowork with chat?**

No. When your account moves to the new Claude experience, your chats, Claude Cowork tasks, projects, settings, connectors, skills, artifacts and files all come along. Old Cowork tasks are listed with your chats in a single Recents list, and they open as they did before, so you can continue them. The model picker and the "Code" tab don't move. There is one exception on Enterprise plans: tasks that ran on your computer need Cowork on for both your role and your organization, and they open read-only if an admin turns it off for either.